The few-shot technique, which also goes by multishot prompting, adds a handful of well-crafted examples to a Claude prompt. It ranks among the most reliable ways to steer the format, tone and structure of output from current Claude models, including Claude 4.6 and later models and Claude Haiku 4.5. The examples also improve accuracy and consistency. For best results, a prompt includes 3–5 of them.